**Q: When openshell-policy reuses a sandbox and the check fails for any reason, it throws the sandbox away and builds a new one, yes?**

Only for one result. On reuse or restart, `verify-sandbox` in the openshell-policy reference (anthropics/claude-quickstarts) proves the sandbox's current policy against the base rules plus the ceiling (the signed access limit) as it is now. On `exceeds_boundary`, reported with its own exit code, 4, the sandbox is replaced from a freshly proved starting policy. With no answer, no worker runs and the sandbox is kept: the ceiling is untrusted, the prover said `unsupported`, `inconclusive`, `invalid_input` or `error`, or agentpolicy itself failed. Separately, a sandbox is replaced before any proof if it was made for another profile or agent, or has lost the base rules because a stop locked it down.